A worker, in the Docker Compose stack of self-hosted Claude Managed Agents (for development, not production), runs one session's sandbox container at a time. The stack starts 10 of them, which caps it at 10 session containers at once. A session takes a free worker at the moment it is created, before any message is sent, and a session that never receives a message keeps its worker for up to an hour. With all 10 taken, the tool calls of any other session wait.